**Whose side failed this morning?**

A property management company screens staff prompts to Claude with its own AI security server. Checks failed briefly this morning, and the on-call developer wants to know whether her server or Anthropic was at fault.

For Inference hooks, the Claude Enterprise feature that sends requests to that server for verdicts, the place to look is **Recent errors** on the settings page. Each entry gives the time, an error type and a category. `webhook_error` points to a problem with the endpoint or the connection to it. `relay_error` marks a failure inside Anthropic's systems.

Timing matters. The list holds the 10 most recent failures and clears an hour after the last one, so by afternoon a morning incident may be gone. Entries never contain request content or the endpoint URL, so they won't show her which prompt was involved.